While cleaning up the request builder for a podcast-production assistant, a developer deletes every beta header, reasoning that tools running on Anthropic's side don't need them. Her `tools` array includes `advisor_20260301` and `mcp_toolset`.

Those are the two server tools on Claude Platform (tools that run on Anthropic's infrastructure) that do need a beta header, so both headers have to go back:

- The advisor tool, `advisor_20260301`, needs `advisor-tool-2026-03-01`.
- The MCP connector, `mcp_toolset`, needs one of `mcp-client-2026-11-21`, `mcp-client-2026-09-15` or `mcp-client-2025-11-20`, and it must be one that her platform accepts.

The MCP header has a second job. Most Anthropic-provided tools carry a date suffix in their `type` string, but `mcp_toolset` is not date-versioned. Its versioning is carried in the `anthropic-beta` header instead, so she has no dated `type` to look for.